**Does an edited Claude conversation trigger the 400?**

Comparing two requests answers this for a given call. Take a history produced by the target model, such as Claude Opus 5.5, and edit it ahead of a `thinking` block. Send both versions with the beta header `thinking-binding-controls-2026-08-01` and no `prefix_mismatch_behavior`. If only the edited version returns 400, it received the error; `thinking_mismatch_allowed` entries show that it was let through. Nothing can be concluded from an empty `input_transformations` array, or from a Message Batches API 200, which arrives in both cases. This is how preserved-thinking enforcement is probed.